Suppose you are using Claude Code through its VS Code extension and want to ask a quick side question, then follow up on the answer, while keeping the main conversation history unchanged. The extension gives you a side question panel for this, and follow-ups go there too. It differs from the terminal version, which uses an overlay with no follow-up turns. To open the panel, type `/btw` and your question in the extension's chat panel, with extension version v2.1.227 or newer installed.